**`CLAUDE_CODE_DISABLE_MODEL_ACCESS_FALLBACK`**

`CLAUDE_CODE_DISABLE_MODEL_ACCESS_FALLBACK=1` makes Claude Code fail a request when Google Cloud's Agent Platform (formerly Vertex AI) rejects the session's model as unavailable, rather than switching the session to another model.

```bash
export CLAUDE_CODE_DISABLE_MODEL_ACCESS_FALLBACK=1
```

The variable does not override a fallback model chain, meaning replacement models you configured yourself. Claude Code still moves to that fallback, so delete the chain as well if you want a failure.